Contact enrichment is one of the pre-built skills in the Apollo plugin for Claude Code and Cowork. It accepts a name, an email or a LinkedIn URL and fills in that contact's details. The plugin's marketplace listing says Apollo returns a full contact card with email, phone, title, location and company details in seconds, and that this holds even for fuzzy lookups where an exact match isn't available.